In Claude Enterprise, the part of an MCP tunnel install called the setup component stores the tunnel domain and the tunnel ID the first time it runs. It has no way to check the domain, so an incorrect one can be stored. Repair follows a dedicated procedure whose steps go in a fixed order: edit the wrong value without deploying it, get credentials for the correct tunnel where needed, then deploy. For a research preview tunnel in claude.ai, the procedure applies only on release 3.0.0 or later.